A solo developer maintains a recipe-costing tool for restaurants on a single VM. He wants Claude to call his private ingredient-price server, but he has no identity provider to issue tokens to his workloads.

MCP tunnels on Claude Platform, a research preview on the Claude API that connects a workspace to private Model Context Protocol (MCP) servers, allow manual authentication for this situation. The recommended method, programmatic access, depends on Workload Identity Federation and a registered OIDC issuer. Manual authentication instead has the developer supply static credentials to the tunnel stack, the components running in his network. Two are needed. The first is the tunnel token, which he gets from the Claude Console. The second is a server certificate signed by a certificate authority (CA) that he registers in the Console. The CA registration matters, since Anthropic does not connect to a tunnel until one is registered.